**Error AADSTS9010010 when signing in to a managed MCP server in Claude Desktop**

Microsoft Entra ID can reject the OAuth `resource` parameter with AADSTS9010010. For this case, and for any other identity provider that refuses the parameter, third-party deployments of Claude Desktop gained `oauth.omitResource` in v4.29.0, released 2026-10-27. An administrator sets it on the remote `managedMcpServers` entry. A server that uses it is loaded only when the entry also has `oauth.clientId` and an API `oauth.scope`, and there is exactly one sign-in server.